**Trying Claude Mythos Preview with streaming: the reasoning panel stays blank. Is that a preview limitation?** *Thinking blocks clearly arrive, yet there's nothing to render.*

It's a default, and Claude Mythos Preview shares it with Claude 4.7 and later models. The thinking display setting determines what text the `thinking_delta` events carry. On those models it defaults to `"omitted"`, which means no text.

To fill the panel, set the display to `"summarized"`. The deltas then carry a summary of Claude's reasoning. Timing depends on the model: the summary either streams while Claude thinks or arrives after the reasoning ends. Design the panel for both cases, since it might remain empty during the reasoning even with `"summarized"` set.